**Which ID to keep after a slow end-customer registration**

Keep the `uprof_` ID that came back in the response, save it on your customer record, and send only that one on later Claude API requests. The question arises when registration times out: Anthropic's SDK can retry the request, and the one call in your code can then result in a pair of records. The second is a harmless leftover that you may delete. This is a side effect of retries on the user profile create call.